`Anthropic` became the package name of the Anthropic C# SDK in version 10.0.1, released on 2025-11-18, when the C# package was renamed. That release also enabled publishing to NuGet, the .NET package manager. Its README was updated to cover NuGet instead of just GitHub, and the version references in the README were refreshed too.